An analytics company's product manager notices that when users ask an assistant about sales, her integration replies with paragraphs of numbers where a chart would be clearer. MCP Apps addresses this. It is the first official extension to the Model Context Protocol (MCP), and it lets a tool return an interactive interface, such as a chart, form or dashboard, rendered inline in the chat interface. In its April 22, 2026 article, Anthropic said servers that ship MCP apps tend to see meaningfully higher adoption and retention than servers returning text alone. It suggests using the extension to put a product's UI in front of agents or end-users at the moment it matters. The extension is supported in Claude.ai, Claude Cowork and many other AI tools, so her server's tool could return the chart directly in the conversation.